**I'm writing a parser for the response after changing a service account's workspace role. What does a success look like?**

A 200 from the Claude API's Update Service Account Workspace Member endpoint returns a `ServiceAccountWorkspaceMember` object. The example response, with placeholder IDs, is:

```json
{
  "created_by_actor_id": "created_by_actor_id",
  "implicit": true,
  "service_account_id": "service_account_id",
  "type": "service_account_workspace_member",
  "workspace_id": "workspace_id",
  "workspace_role": "workspace_admin"
}
```

Six fields appear there. `implicit` is a boolean, and the other five are strings: `created_by_actor_id`, `service_account_id`, `workspace_id`, `workspace_role`, and `type`, whose value is `"service_account_workspace_member"`. The endpoint is `POST /v1/organizations/workspaces/{workspace_id}/service_accounts/{service_account_id}`.